**Q: My search tool groups hits under each query variant, so a popular excerpt shows up in several groups. What should the output sent to Claude look like instead?**

Print each passage exactly once in that result. Tag it with the queries that returned it, so the grouping information survives, and keep the label Claude cites it by, so citations still resolve. An excerpt found by two query variants becomes one entry that names both variants.

The tempting shortcut is to keep the groups and write "already shown above" where a repeat used to be. Avoid it. Faced with a pointer, the model may run the search again or drop facts it needed. On the Claude API this cleanup is worthwhile only when repeats are more than a small share of input tokens.